**Magic words at the end of every prompt**

A computer science student, Jonas, ends each Claude Code prompt with `think harder` because a classmate said it unlocks deeper reasoning. He is now stuck on a race condition in his operating systems project and wants Claude to reason more carefully.

In Claude Code, `think hard`, `think harder` and `be thorough` aren't keywords. They are ordinary prompt text that nudges Claude within its effort setting and doesn't raise it. The effort setting is the control for how hard Claude reasons, so that is what Jonas should change for a whole stretch of difficult work.

For one hard question, `ultrathink` still works. It asks for deeper reasoning on that single turn without touching the effort setting:

```text
ultrathink: why do these two threads deadlock on shutdown?
```